The job-ticket system at a print shop has a hand-trimmed project file, and a snippet that extracts text from Claude's reply refuses to compile there:

```csharp
foreach (var text in response.Content.Select(b => b.Value).OfType<TextBlock>())
{
    Console.WriteLine(text.Text);
}
```

Sample code for the Anthropic C# SDK assumes implicit usings, a project setting that `dotnet new console` turns on. The developer should look in the `.csproj` for this line:

```xml
<ImplicitUsings>enable</ImplicitUsings>
```

When it is absent, the `System` namespaces have to be imported by hand at the top of the file. The candidates are these, and only the ones the code needs must be added:

```csharp
using System.Linq;
using System.Collections.Generic;
using System.Threading.Tasks;
using System.IO;
```

For the print shop's loop, `Select` and `OfType` call for `using System.Linq;`.